**Q: I'm reviewing sec-default before a Claude Code rollout. Where does its hold on the generic permission prompt fall short?**

The mod's documentation states limits for the plain prompt, an ask that names nothing and that no host answers. That hold depends partly on whether managed settings set permission policy, and a managed source reads as setting nothing if it was denied, has not arrived yet, or is replaced by an administrator's higher one, apart from what the engine takes from every source. The `--restricted` flag is not seen. Where nothing is set, every ask that names nothing is a person's plugin's to settle, and that includes the engine's safety prompts.